**Our staging and production environments sit under unrelated accounts. Copying Claude Fable 5.2 conversations from one to the other for debugging should reproduce everything exactly, shouldn't it?**

Not the reasoning. `thinking` blocks are the parts of a response that carry the model's reasoning, and the Claude API drops Claude Fable 5.2 thinking blocks that a different account produced. A production conversation replayed through an unrelated staging account therefore runs without those blocks, even if you copied them unchanged.

To keep them, send each stored conversation through the account that created it, or through an account linked to that one. Recording the originating account next to each saved conversation lets your replay tool pick the right one.